When AWS credentials exist in several places, a Claude Platform on AWS client prefers the source that ranks highest. An assumed role or instance metadata comes last. The shared profile ranks above it, and the environment (`AWS_ACCESS_KEY_ID`, `AWS_SECRET_ACCESS_KEY`, `AWS_SESSION_TOKEN`) ranks above the profile. Explicit constructor arguments outrank all of them. A machine with both exported keys and a shared profile thus uses the exported keys. This ordering is the standard AWS credential precedence chain.